**I set `"model": "claude-sonnet-5-5"` in my agent update on Bedrock and got a 400. The name is spelled correctly, so what's wrong?**

The spelling is fine, but Amazon Bedrock doesn't accept that kind of value. The Claude Managed Agents Update Agent endpoint on Bedrock (beta) wants an inference profile ID in `model`, and it refuses three other forms with a 400 error:

- a Claude model name, like your `claude-sonnet-5-5`
- an ID lacking a geography prefix, like `anthropic.claude-sonnet-5-5`
- an inference profile ARN

So adding only `anthropic.` in front won't fix it, and neither will pasting the profile's ARN. Send the ID with its geography prefix:

```json
{"model": "us.anthropic.claude-sonnet-5-5"}
```

That prefix (`us.`, `eu.` and `global.` are examples) decides where the model runs.